The inventory-planner skill in Anthropic's small-business plugin renders its buy list as an HTML artifact in the house artifact style defined at `../../shared/artifact-style.md`. The artifact contains a stockout table sorted by stockout date with mono tabular-nums numerals, urgency status pills (order now / order soon / fine / past the point of no return), a reorder panel with quantities and dollar totals, and a slow-movers section showing the cash tied up. The chat summary is kept as well; the skill describes the artifact as "the full picture, not the only one."